**Which models can run faster on Google Cloud's Agent Platform**

Tomasz, a data engineer, reaches Claude Code through Google Cloud's Agent Platform. He wants shorter waits while he repairs a broken pipeline live, and he wonders which model and release will allow it.

Fast mode fits this work: it makes supported models up to 2.5x faster at a higher cost per token. On Agent Platform it can be turned on for two models, each with its own minimum release:

| Model | Claude Code version |
| - | - |
| Fable 5.2 | v2.1.322 or later |
| Opus 5.6 | v2.1.354 or later |

Tomasz has v2.1.330, which covers Fable 5.2 but needs an update for Opus 5.6. Either model must run in the global region or the US or EU multi-region.

One exception affects where he works: in the Code tab of Claude Desktop, Opus 5.6 runs at standard speed on Agent Platform.